**I'm new to using Claude with plugins. Do I have to learn special commands for Wealth.com, and where would the answers about my clients come from?**

The Wealth.com listing in the Claude marketplace says that advisors ask in plain language, so a request can be phrased as an ordinary question about a client. As for the answers, the listing describes them as "grounded in your clients' actual documents and estate data." It also states that all of this takes place within the firm's authenticated Wealth.com access. The listing presents these three points together as what it means for the plugin to be "Built for the advisor workflow."